**Q: If I set `forced_tool_choice_supported: false` on self-hosted Claude Managed Agents, which requests does that actually change?**

It affects a narrow set. The field, part of a model's `models.settings` entry, says whether the model accepts a request that forces it to call one tool. The server sends that kind of request in one situation only, which is running a `web_search` or `web_fetch` call. With the field at `false`, the server never forces a tool on that model.

```yaml
models:
  settings:
    acme-sonnet:
      fast_supported: false
      forced_tool_choice_supported: false
```

The value applies to the model ID it sits under, so other models keep their own. `models.settings` can be set only in the settings file, and you restart your servers after editing it.